**Our custom connector has a tool that only looks up data. Shouldn't read-only tools be free of the per-task approval restriction in Claude Cowork?**

Only when the connector annotates them as read-only. On Team and Enterprise plans, the organization setting **Allow "Always allow" for connector tools** (off by default) controls whether members can skip per-task approval for write-capable connector tools in Cowork. The exemption for read-only tools depends on the connector's annotation, so a tool that merely reads but carries no such label doesn't qualify. Most custom connectors don't annotate their tools, and on those connectors every tool is gated by the setting, lookups included.